**Q: New to this! I opened Claude Code in my terminal, realized I wasn't signed in, and ran `/login` with my claude.ai account. It worked, but none of my claude.ai skills are showing up. What did I miss?**

You need to restart Claude Code. Signing in with `/login` partway through a session doesn't start syncing the skills from your claude.ai account in that session. After a restart, Claude Code downloads your account's skills in the background when the new session starts. Terminal syncing requires Claude Code v2.1.273 or later. Once you're back in, run `/skills` and look for the group labeled `claude.ai sync`, which lists the skills that came down from your account.